`forceLoginMethod` and `forceLoginOrgUUID`, when set in Claude Code's managed settings, are not checked by Cowork (local mode) tasks. Claude Desktop signs each task in, so the task skips both checks. For Cowork, `forceLoginOrgUUID` belongs in the Claude Desktop policy, the separate set of settings that a device management tool installs as a macOS configuration profile or as Windows registry values. Its value is the organization ID. If Claude Desktop can't read the value as an organization ID, nobody can use the app on that computer.